Reliably good results on one kind of task are the signal for letting Claude act more independently in a channel. Getting to that point requires that both you and Claude have ways of checking the work. This gradual approach, extending trust a step at a time, is one of three habits recommended for people who use Claude Tag in their team's channels and threads.